Tool use adds tokens to Claude API traffic through one parameter and two kinds of content block. The `tools` parameter in a request contributes the names, descriptions and schemas of the tools. Content blocks of type `tool_use` contribute tokens in both directions, since they appear in responses and in requests. Content blocks of type `tool_result` appear in requests and contribute tokens there. A cost estimate for a tool-using application should count all three.